Before a quarterly review, a procurement analyst faces a stack of long supplier contracts stored in Box. She wants to ask when one agreement ends, get a short version of another, and pull figures out of the rest, all from Claude Code, which she uses for her scripts.

Her three tasks correspond to what the Box plugin offers through Box AI, the AI capability that the plugin's listing names. According to that listing in the Claude plugin marketplace on claude.com, the plugin for Claude Code lets users "use Box AI to answer questions, summarize documents, and extract data." The end date is a question to answer, the short version is a summary, and the figures are data to extract. The listing adds that this is done without leaving one's workflow. It appears at https://claude.com/marketplace/plugins/box.